**Q: New here, sorry if this is basic. What exactly is a "progress update" in Claude's thinking feature, in terms of what my code receives?**

What your code receives is a block. Progress updates in the Claude API's thinking feature come as blocks, and two things about them are defined: where the blocks sit and how they stream. Your code can be written against that defined position and streaming behavior instead of guessing from sample output.

There's one condition to know up front. Only the models that support progress updates write them, so you can't expect them from every Claude model. Anthropic's progress updates reference lists which models write them, describes placement and streaming, and explains how to handle responses that stop early. Start by confirming that your model is among those listed.